**Where a `plugin_`-prefixed ID goes**

An identifier that begins with `plugin_`, such as `plugin_01JyHfbRkZvD1gW7oTqXc3Ne`, names a Plugin in the Claude API's Plugins API, which only Claude Enterprise organizations can use. To read an organization-owned Plugin's installation settings, that ID is placed in the URL between `plugins/` and `/installation_settings`. List Plugin Installation Settings calls this segment the `plugin_id` path parameter.

```
GET /v1/organizations/plugins/plugin_01JyHfbRkZvD1gW7oTqXc3Ne/installation_settings
```